Hana has a database migration going in one terminal and is writing API code with Claude Code in another. To check progress she keeps switching windows and scrolling, and when she wants to brief a session she retypes a summary by hand.

With Claude Code's cross-session messaging, which delivers text from one of her sessions to another, she can just tell Claude in plain language what the other session should know or do:

```text
Ask the session running in my other terminal whether the migration finished
```

She can also request a briefing without dictating it:

```text
Explain what we just did to the session working on the payments API
```

These are prompts Hana types to her own session, not the messages that get sent. Claude composes the actual message itself, so its wording varies.